An event planner's nephew, Diego, is building her a dashboard that shows storm warnings before outdoor weddings. It calls the weather server from the official Model Context Protocol (MCP) example for the TypeScript SDK, and he has been guessing at the field names in the results.

The output schema of the `get_alerts` tool, which declares the shape of its result, answers the question. The result is an object with an `alerts` array of active alerts, empty if there are none, and each item has five string fields:

```typescript
const alertsOutputSchema = z.object({
  alerts: z
    .array(
      z.object({
        event: z.string().describe("The kind of weather event"),
        area: z.string().describe("The area the alert covers"),
        severity: z.string().describe("How severe the event is"),
        description: z.string().describe("What is happening"),
        instructions: z.string().describe("What people in the area should do"),
      }),
    )
    .describe("Active alerts, empty if there are none"),
});
```

Here `z` is imported from `zod/v4`. Diego can give each of `event`, `area`, `severity`, `description` and `instructions` a column, and show a calm day when the array is empty.